"Risk insights, analytics, and decision intelligence" is the tagline under which a credit data offering appears on the Claude marketplace. Someone who wants that offering in Claude can open the page at claude.com/marketplace/plugins/moodys-analytics and follow its "Add to Claude" link. The product listed on that page is named Moody's Credit MCP, although the address itself ends in moodys-analytics.